Kenji has several hundred manual excerpts from a bicycle manufacturer and needs to turn them into vectors that can be searched by similarity before Claude answers dealer questions. The Claude Cookbook's retrieval augmented generation (RAG) guide, published July 2, 2024, generates these vectors, called embeddings, with Voyage AI through the `voyageai` Python package. Its `VectorDB` class accepts an `api_key` and falls back to the `VOYAGE_API_KEY` environment variable when none is passed. Texts go to the `voyage-2` model in batches of 128:

```python
if api_key is None:
    api_key = os.getenv("VOYAGE_API_KEY")
self.client = voyageai.Client(api_key=api_key)

batch_size = 128
result = [
    self.client.embed(texts[i : i + batch_size], model="voyage-2").embeddings
    for i in range(0, len(texts), batch_size)
]
self.embeddings = [embedding for batch in result for embedding in batch]
```

The last line flattens the batches into one list. Kenji needs a Voyage AI key in addition to his Anthropic key.